**`inference.model_id_overrides` across cloud providers**

`inference.model_id_overrides` is an optional map in the settings file of a self-hosted Claude Managed Agents server. Each key is a Claude API model ID, and each value is the name that the model has in your cloud account. Both must refer to the same model.

| Provider | Example entry |
| --- | --- |
| Amazon Bedrock | `claude-opus-5-6: us.anthropic.claude-opus-5-6` |
| Claude Models on Google Cloud (Google managed) | `claude-haiku-4-5: claude-haiku-4-5@20251001` |
| Microsoft Foundry | `claude-opus-5-6: team-a-opus` |